# Pairing session: steering Claude mid-conversation on Amazon Bedrock

Two engineers are working on a coding assistant that calls Claude through Bedrock's `bedrock-runtime` endpoint.

**Priya:** Halfway through a chat, I want to tell Claude that the user has moved to a different repository. We're on the Converse API. Where does that instruction go?

**Tomás:** Converse accepts system instructions in its top-level `system` parameter. To add them mid-conversation, switch to InvokeModel, which supports mid-conversation system messages on select models.

**Priya:** Our config says Claude Sonnet 5.

**Tomás:** That model doesn't have the feature. Either we migrate to a model that supports it, or we put the instruction in the top-level `system` field.

**Priya:** Suppose we migrate. Can that same message change effort when the task gets harder?

**Tomás:** Yes, through per-message effort, which is in beta. In an InvokeModel request, a `role: "system"` message can set `output_config.effort`. You need two things at once: the `mid-conversation-output-config-2026-07-01` beta on the request, and a model listed for per-message effort on `bedrock-runtime`. That list is separate from the one for system messages, so check both.

**Priya:** I tried it on a test branch and got a 400: `messages.2.output_config: Extra inputs are not permitted`.

**Tomás:** The number is the index of your `system` message in `messages`, so the entry at index 2 is the one with the field. The general form is `messages.N.output_config: Extra inputs are not permitted`. It can appear when the beta is missing or when the model doesn't support per-message effort.

**Priya:** I never sent the beta.

**Tomás:** Add it, then confirm that the model is supported, since either gap can produce the same error.